**Planning a key for a job that exports group rosters**

Before provisioning credentials for a job that exports every group with its people, count the calls it makes against the Claude Compliance API. It lists groups, may fetch one group by ID, and then requests each group's members. The first two calls are authorized by one scope and the member call by another, so neither scope is enough alone. The Compliance Access Key therefore needs `read:compliance_org_data` for List Compliance Groups and Get Compliance Group, together with `read:compliance_user_data` for List Compliance Group Members.